The Zoho Payroll MCP connector, which appears on Claude's marketplace, works with five kinds of payroll items according to its listing: pay runs, employees, salary components, payslips and reimbursements. For these, the listing names four actions, saying that the connector can create, run, track and manage them. It is presented as a way for AI assistants to do payroll work using natural language.